"Key facts" and "Matter-specific overrides" are two sections of the `matter.md` template in the privacy-legal plugin's matter-workspace skill (Anthropic's claude-for-legal repository). Key facts runs 2–5 sentences: what the matter is about, who the stakeholders are, what's at stake, and what makes it different from the default playbook. Matter-specific overrides holds any deviation from the practice-level playbook that applies to this matter and only this matter. The template's examples are:

```markdown
- [e.g., "LoL cap: client requires 24 months, not house standard 12."]
- [e.g., "Tone: relationship-preserving — counterparty is a strategic partner."]
- [e.g., "Governing law: must be English law, not Delaware."]
```